**I'm an employee, and I once asked Claude at work about my mortgage and a family matter. My company runs smart reports. Does that count as something the report keeps private?**

Those subjects fall under personal life, a restricted topic in smart reports, the Claude Enterprise feature that analyzes how a team uses Claude. Personal life covers family, relationships, personal finances, personal legal troubles, and other non-work life.

If Claude identifies your session as involving personal life, it is used only for aggregate analysis and the report shows no summary of it. Personal conversations also don't include individual sessions or names. Whoever creates the report can't ask custom questions about personal life. The block on such questions and the aggregate-only handling are always on, and your organization can't turn them off.